Ingrid, a data engineer, pipes the output of a scripted Claude Code run into a program that writes each line to a remote database. Each write is slow, so her program falls behind what Claude Code produces. She added a long `sleep` to her wrapper script, unsure whether Claude Code quits the moment its own work is finished.

It doesn't quit immediately. When `claude -p` streams events, for example with `--output-format stream-json --verbose --include-partial-messages`, and the program reading the stream is slow, Claude Code waits for the queued output to drain before it exits. That wait is bounded: it lasts up to 30 seconds.

Ingrid should plan around that 30-second limit. One option is to have her program read lines promptly into its own buffer and perform the slow database writes separately from the reading.